Anthropic's absolute scores on one knowledge-work benchmark may not line up with published numbers, because a Claude model did the grading. That benchmark is GDPval, released by OpenAI in 2025, which judges work deliverables using a rubric for each task. The run behind Anthropic's Claude Platform cost and intelligence measurements gave a single attempt to each of 210 tasks in the released gold set.